**Q: I'm new to this. I'm building a support chatbot with Claude on Amazon Bedrock, and it happily answers anything at all. How do I make it stick to what my product is about?**

Use a system prompt. A system prompt is a set of instructions that you send to Claude separately from the user's messages, and it is the tool for controlling how a chatbot built for a specific use case responds. It turns a general-purpose AI into a specialized assistant that follows specific guidelines and stays on topic.

For an AWS support bot, for example, the guidelines might be that answers cover hosting on AWS, setup steps and related AWS services, and leave out competitors and non-cloud topics. On Amazon Bedrock you supply the system prompt through the top-level `system` parameter of the `converse` call.